A 3D-printing shop is rewriting its job queue from TypeScript to Rust. One screen shows which part models are attached to an agent's current job, and the engineer needs the equivalent call in the new language.

In Claude Managed Agents (beta), files mounted in a session are resources, and `GET /v1/sessions/{session_id}/resources` lists them all. The method differs by SDK:

- Python, TypeScript and Ruby: `client.beta.sessions.resources.list()`
- Java and Rust: `client.beta().sessions().resources().list()`
- Go and C#: `client.Beta.Sessions.Resources.List()`
- PHP: `$client->beta->sessions->resources->list()`
- CLI: `ant beta:sessions:resources list`

The Rust rewrite therefore uses the form with parentheses after every segment. Each listed resource carries an `id` (`ID` in C# and Go), which is the value used to delete that resource from the session.